**I had Claude's strict tool use down as plain "ZDR eligible" in my notes, no asterisks. Is that accurate?**

Your notes need the asterisk. For zero data retention (ZDR), strict tool use, meaning tools defined with `strict: true` so their inputs match a JSON Schema, has the status "Eligible (qualified)". It is not listed as unconditionally eligible, and restrictions apply to Covered Models.

A corrected note would read: qualified eligibility, Covered Models restricted, prompts and Claude's outputs not stored, and the JSON schema cached for up to 24 hours since last use. These terms apply to requests on the `/v1/messages` endpoint.